Priya maintains a data pipeline and keeps one long Claude Code session open all day. Her bar at the bottom of the terminal already counts prompt cache misses, meaning requests that re-processed content the cache already held. Each time the number goes up, she scrolls back through the conversation and guesses at the reason.

Claude Code already makes that diagnosis and passes it to the status line, the customizable bar that runs a shell script and feeds it JSON session data on stdin. The `prompt_cache.last_miss_cause` object reports what Claude Code identified as the likely cause of the most recent miss. It requires Claude Code v2.1.260 or later, and it can be `null`, so Priya adds a fallback in her Bash script:

```bash
input=$(cat)
echo "$input" | jq -r '.prompt_cache.last_miss_cause.causes[0] // empty'
```

The value is a likely cause and covers only the latest miss.